**Zoom Video SDK UI Toolkit**

The Zoom Video SDK UI Toolkit is a set of ready-made user interface components that add video conferencing to a web application, so developers do not have to build a custom video UI from scratch. The partner-built Zoom plugin for Claude, kept in the anthropics/knowledge-work-plugins GitHub repository, describes the toolkit as "a complete, production-ready video interface that works across frameworks." The plugin covers it in a use-case guide titled "Pre-built Video UI with UI Toolkit."